A high school teacher keeps his trip notes in a wide spreadsheet that becomes unreadable on a phone, and he pastes photo links into a separate note. Claude can instead deliver the itinerary as a Word document designed for mobile use. He asks for it in these words:

"Create a Word document designed for mobile use: day-by-day timing, addresses, alternatives when places are full, daily budget estimates, and neighborhood context. Include small thumbnail photos (160x120px) at key locations paired with clickable links to real photo galleries so I can preview places visually and browse full image sets."

The thumbnails, meaning small preview pictures, let him see a place at a glance, and the links lead to fuller image sets. Because the format is editable, he can update the file when plans change.